A freelance developer named Kofi launches a freshly downloaded course chatbot and chats with Claude without trouble. He expected document reading and editing as well, and suspects that his download is incomplete.

Nothing is missing. The starter version of the MCP chatbot project, `cli_project.zip`, in the Claude Academy course "Claude with Google Cloud's Vertex AI" already includes basic chat functionality with Claude. The rest is what he builds: the following videos add MCP server capabilities and document management features to create a fully functional document-aware chatbot. The MCP server is the component that exposes two tools to Claude, one to read a document's contents and one to update them.

Kofi continues building on the starter, and he can check his work against the finished version, `cli_project_COMPLETE.zip`.